**Choosing a Claude Code settings file by audience**

Decide first who a Claude Code setting should reach, and the file follows. A setting for you across all projects on a machine goes in `~/.claude/settings.json`, the User scope. One for everyone working in a project belongs in that project's `.claude/settings.json`, the Shared project scope. For you in a single project, use `.claude/settings.local.json`, the Project local scope. An organization-wide setting arrives through `managed-settings.json`, other managed sources or the claude.ai console, which make up the Managed scope. Claude Code calls this reach across people and projects a scope.